A broken measurement, in the `/claude-api hillclimb` flow, means an eval harness whose numbers do not reflect how the Claude-powered app really performs. The flow repeatedly changes the app and re-runs a fixed eval, and it treats climbing on such a harness as worse than not climbing at all. The loop would "improve" an artifact of the measurement, announce success and ship nothing real. Before the first round is spent, the flow therefore demands proof that the eval is trustworthy, which is a higher bar than showing that the eval executes.